A platform administrator is setting up an unattended nightly job in Python, with nobody around to click approve. The job should let Claude launch a script that coordinates many agents, and she needs to know which permission to grant.

The tool is named `Workflow`. It is what Claude calls to launch a dynamic workflow, the Claude Code feature in which Claude passes a JavaScript orchestration script to a runtime that executes it in the background. The Claude Agent SDK auto-approves tools listed in `allowed_tools`, so she adds `Workflow` to that list.

The SDK has no interactive permission prompts; tool calls follow the rules she configures. The spawned subagents run in `acceptEdits` mode and inherit the allowlist. The prompt still has to ask for a workflow in plain words, and the job needs `claude-agent-sdk` 0.2.90 or later.